Datadog Agent Observability correlates agent telemetry with four other kinds of data: APM (application performance monitoring), logs, infrastructure and RUM (real user monitoring). Datadog calls the result full-stack context. With it, according to the product's Claude Marketplace listing, teams can pinpoint issues across prompts, models, tool calls and downstream dependencies.